**Troubleshooting: the terminal tab in Claude Code**

*No progress indicator appears on the tab or taskbar.* Claude Code reports that a session is busy only to terminals that support the indicator, which are ConEmu, Ghostty from version 1.2.0, and iTerm2 from version 3.6.6. In a supported terminal, look at **Terminal progress bar** in `/config`. That row corresponds to the Boolean `terminalProgressBarEnabled`, which is `true` by default and ends the reporting when set to `false` in any settings file.

*No settings file mentions the key, yet the indicator is off.* Check `~/.claude.json`. A `terminalProgressBarEnabled` value left there by an older version of Claude Code applies when no settings file sets the key. The `theme` key follows the same rule.

*The indicator is still showing after Claude finished its turn.* This is expected when background subagents or dynamic workflows are still running. It goes away once the session is idle.

*The tab title changed after I named the session.* Claude Code normally titles the tab with text generated from the conversation. Naming a session with `/rename` or `--name` puts that name on the tab instead, because `terminalTitleFromRename` defaults to `true`. To keep the generated title, add this to any settings file:

```json
{
  "terminalTitleFromRename": false
}
```

The session keeps its name, so `/resume <name>` and the session picker still find it.

*I set that key to `false` and the title still updates.* The key only decides between the session name and the generated title. To have Claude Code stop updating the terminal title altogether, set `CLAUDE_CODE_DISABLE_TERMINAL_TITLE` to `1`.